**`createSdkMcpServer` and `create_sdk_mcp_server`: several tools in one server (Claude Agent SDK)**

`createSdkMcpServer` (TypeScript) and `create_sdk_mcp_server` (Python) wrap custom tools, which are your own functions that Claude can call, in the Claude Agent SDK's in-process MCP server. One such server is not limited to a single kind of tool: a database tool, an API gateway tool and an image renderer can all sit in it together. In the TypeScript snippet below, each entry in `tools` stands for a tool you built earlier with the `tool()` helper.

```typescript
const appServer = createSdkMcpServer({
  name: "app",
  version: "1.0.0",
  tools: [databaseTool, apiGatewayTool, imageRenderer]
});
```